**Questions and Answers: Claude Web Search for Researchers**

*What is Claude's web search?*
It is a feature, launched by Anthropic in March 2025 for conversations with Claude 3.7 Sonnet, that lets Claude search the internet and use what it finds in a response.

*What did Anthropic say researchers can do with it?*
Researchers were one of four groups named in the March 2025 announcement. Anthropic said they can build stronger grant proposals and literature reviews with Claude and web search.

*By what means?*
The announcement gave three: searching across primary sources on the web, spotting emerging trends, and identifying gaps in the current literature.

*Does the researcher have to collect the search results first?*
No. Anthropic's wording was: "Instead of finding search results yourself, Claude processes and delivers relevant sources in a conversational format." The relevant sources arrive as part of the conversation.

*How can a researcher tell where a statement came from?*
Direct citations serve this purpose. Anthropic said that Claude provides them when it incorporates information from the web into its responses, so that users can easily fact-check the sources. Someone preparing a literature review can use those citations to check a claim against its source.

*Which researchers can use it?*
Anthropic's update of May 27, 2025 said that web search was available on all Claude plans, globally.